The Orshot connector lets Claude both build templates and render them. Given a brief, Claude can create a template for the Orshot studio, Orshot's template design tool, and refine it, with interactive inline previews along the way. Claude can also render any template with the user's data. Orshot's marketplace listing gives OG (Open Graph) images, ad creatives, certificates, invoices, carousels and reels as examples of what can be rendered.